At a manufacturer with several divisions, sales, procurement and engineering each launched their own AI agents, and the chief information officer finds that no single group decides what gets deployed. A written policy exists, but she needs more structure around it.

The Enterprise tier of Anthropic's "Zero Trust for AI agents" guide calls for a formal governance framework with stakeholder oversight. Enterprise is the tier meant for larger teams, multiple agentic deployments, and environments where a single compromise carries meaningful business impact.

The framework has four elements. First comes a cross-functional AI governance committee that includes security, legal, compliance and business stakeholders. The organization also implements approval processes for new agent deployments, creates risk assessment procedures specific to agentic systems, and conducts regular policy reviews. These strengthen the Foundation tier's documented policies rather than replacing them.